**Q: I need to shut off one of our org's API keys for a while without getting rid of it. Is there an endpoint for that?**

Yes. The Claude API has a Disable API Key endpoint that turns a key off until someone enables it again:

```
POST /v1/organizations/api_keys/{api_key_id}/disable
```

Put the key's ID in place of `{api_key_id}`. After the call, the key's `status` becomes `inactive`, and any request that uses that key is refused. Because the key stays off until it is enabled again, anything that still depends on it will have its requests refused for that whole period.